Organizations often struggle with AI adoption when they leave change management as an afterthought. The reasoning Anthropic gives is that implementing the technology is not sufficient to transform an enterprise, since the people and the processes around it have to evolve too. Anthropic makes this argument in its Enterprise AI Transformation Guide, in the discussion of driving leadership and stakeholder alignment.